**Q: Are the Organization API endpoints still pre-release in the Anthropic TypeScript SDK? And when did spend limits show up?**

Organization API endpoints became generally available (GA) in version 0.130.0 (2026-09-30). That release also expanded the Admin API with:

- Claude Enterprise analytics, spend limits, and RBAC (role-based access control) groups and roles
- per-user usage and cost reports in the Admin API analytics
- Plugins and Plugin Marketplaces

Version 0.130.0 also allowed removing a plugin's org-wide installation setting.

Spend limits came in two steps on the same day. Version 0.130.0 added them to the Admin API, and version 0.131.0 (2026-09-30) added the endpoint that lists spend limits. Code that lists them needs 0.131.0 rather than 0.130.0.